**File references inside an `ant` stdin document**

A file reference is an `@`-prefixed path such as `@./notes.txt`. When one appears in a stdin document (the JSON or YAML request body passed on standard input), the `ant` CLI for the Claude API expands it: it reads the named file and sends the contents in the request. A document can name any file that the user running the command can read. Use a stdin document only if you trust its source as much as your own command line.